**We hooked up the gateway in the middle of a long Slack thread with Claude, and it acts like the thing isn't there. Do we have to abandon the thread?**

You can keep it. With Claude Tag, new threads pick up a newly connected gateway on their own, while a thread that was already running needs a nudge. Ask Claude in that thread to use the gateway, and include the address, such as `https://gateway.example.com`.

If Claude still can't see it, send this in the same thread:

```text
@Claude !restart
```

Claude then carries on from a fresh session that uses your organization's current configuration. The channel has to be one where the gateway's bundle applies.